A few minutes of conversation are enough to make competitor audits in Claude Cowork follow a team's own standards from then on. The user explains rules like the severity scale and the framing for patterns to steal or avoid, then asks Claude to turn the work done so far in the task into a skill, for example one called `/heuristic-audit`. Reviewing the resulting skill is the next step, along with saving it in case Claude has not done so.